A backend engineer who has built Zoom Meetings integrations before is now working on a board-game site with video tables. He keeps searching for the request that sets up a room before players arrive, and cannot find one.

There is none to find. According to the Video SDK authorization reference in the partner-built Zoom plugin for Claude, Zoom Video SDK sessions differ from Zoom Meetings in that they are not pre-created. No API call is needed beforehand. The session is created automatically when the first participant joins with a given `tpc` (topic) value in their JWT, the signed JSON Web Token that authenticates them.

His server therefore skips any setup step. It signs a token whose `tpc` is, for example, `"game-lobby-5"`, and the session comes into existence when the first player joins with it.